**Q: Am I misreading the Claude Cookbook's `print_summary` tool? I see `counterpoint` in the output but can't find its definition.**

You're reading it correctly. In the April 2024 recipe on JSON extraction with tool use, the Python definition of `print_summary` names `counterpoint` only in the schema's `required` list:

```python
"required": ["author", "topics", "summary", "coherence", "persuasion", "counterpoint"],
```

The `properties` map defines `author`, `topics`, `summary`, `coherence` and `persuasion`, with no entry for `counterpoint`, so that field has no declared type or description. Even so, the sample output, from code that sets the model to `claude-haiku-5-5`, included a `counterpoint` string, a paragraph arguing against the article's position. That is what one sample run showed.